**Claude Models on Google Cloud and Foundry (hosted on Anthropic): async compaction**

Claude Models on Google Cloud (Google managed) and Microsoft Foundry (hosted on Anthropic) support the same models for background compaction, the beta Messages API feature that summarizes a conversation while it continues:

- Claude Fable 5.2, Fable 5.1, Fable 5
- Claude Mythos 5.2, Mythos 5.1, Mythos 5
- Claude Opus 5.6, Opus 5.5, Opus 5, Opus 4.8, Opus 4.7, Opus 4.6
- Claude Sonnet 5.6, Sonnet 5.5, Sonnet 5, Sonnet 4.6
- Claude Haiku 5.5